Order matters when you discard a Claude Managed Agents (beta) session that you no longer need. Save first and delete second. Download whichever session-produced files are worth keeping, since they go away with the session. Confirm that the status is not `running`, as sessions in that state cannot be removed. For the record of what happened, copy the events into logs you control by way of the events API.